**I'm poking around the Claude API's organization endpoints and want to see what a given role is allowed to do. Is there a call for that, or do I have to guess from the role's name?**

There is a call for it. The Claude API has an endpoint named List RBAC Role Permissions, where RBAC stands for role-based access control. It lists the permissions that one RBAC Role grants, and you identify the role by putting its ID in the path in place of `{rbac_role_id}`:

```
GET /v1/organizations/rbac_roles/{rbac_role_id}/permissions
```

The endpoint is documented under the beta organization part of the Claude API reference, on the Permissions page for RBAC roles. That page also defines an object called `BetaRBACRolePermission`, under the heading Beta RBAC Role Permission.